**I wrote `"engines": ">=2.1.0"` in my marketplace entry. Is that the right shape?**

Not quite. In a Claude Code `marketplace.json` plugin entry, `engines` has to be an object, and the version range goes under the key `claude-code`:

```json
"engines": { "claude-code": ">=2.1.0" }
```

`claude plugin validate` distinguishes two mistakes. A non-object `engines`, like your bare string, gets a Warning: `'engines' must be an object such as { "claude-code": ">=2.1.0" }; got <type>. It will be ignored at load time.` An object whose `claude-code` value isn't a version range gets an Error: `Must be a version range such as ">=2.1.0"; got "<value>". It will be ignored at load time.` Whichever level applies, Claude Code disregards the invalid value when loading.